**Seeing a permission error instead of another sign-in**

Mateus is checking that his MCP server rejects tokens lacking the right permission. Whenever the server answers `403 insufficient_scope`, the MCP Inspector starts authorizing again, and he would rather have the failure raised.

The field `oauth.onInsufficientScope` in the server's Inspector catalog entry sets the step-up policy, meaning the response to `403 insufficient_scope`. It takes `reauthorize`, which is the default and explains what Mateus sees, or `throw`. He sets it to `throw` for this test.

His next test concerns an authorization server that issues DPoP-bound tokens. The same entry has `oauth.dpop` for that. It defaults to `false`, and `true` makes the Inspector request DPoP-bound tokens. Only `true` is written to the file, so an entry with no `oauth.dpop` field is not requesting them.